**`/status` and `claude auth status --text` as provider checks**

`/status`, entered at the Claude Code prompt after starting `claude`, shows an `API provider` line. That line contains `on Google Cloud` when Claude Code is using Claude Models on Google Cloud (Anthropic managed). In a CI job, `claude auth status --text` serves as the check instead. Once the provider line looks right, send a test prompt, or run `claude -p "hello"` in CI. Getting a reply confirms that the Google credentials and the IAM role work.